`~~knowledge base` is how the marketing plugin in Anthropic's repository anthropics/knowledge-work-plugins refers to its Knowledge base category, meaning whatever tool the user connects there. The included MCP server is Notion. Confluence and Guru appear as other options. The plugin describes workflows by category, so any MCP server for a knowledge base tool works.